**Puzzled reader:** What is `mcp_server_name` supposed to contain in a Claude Managed Agents tools list? The URL? Some ID that the API returns?

**Answer:** Neither. It holds the `name` that you gave the server in `mcp_servers`. An MCP server appears in two places on the agent: the `mcp_servers` entry says where the server is, and an `mcp_toolset` entry in `tools` points back to it by name. In the Python SDK:

```python
agent = client.beta.agents.create(
    name="GitHub Agent",
    model="claude-opus-5-6",
    mcp_servers=[{
        "type": "url",
        "name": "github",
        "url": "https://api.githubcopilot.com/mcp/",
    }],
    tools=[
        {"type": "mcp_toolset", "mcp_server_name": "github"},
    ],
)
```

The server is named `"github"` here, so the toolset entry says `"github"` as well. If you choose another name, use it in both spots.